**`--web` and `--no-browser`**

Adding `--web` to `ant beta:sessions connect` (`ant` CLI 1.32.0 or later) starts a local server on `127.0.0.1` that hosts the Claude Console's session viewer, prints the URL, and launches your browser. `--no-browser` skips the launch. The server refuses connections from other machines and stays up until Ctrl+C. In the viewer you can message the Claude Managed Agents session, interrupt the agent, and allow or deny tool calls.

```bash
ant beta:sessions connect sesn_011CZkZAtmR3yMPDzynEDxu7 --web --no-browser
```